**Q: Is it true Anthropic's influencer team got back over 100 hours a month by using Claude?**

That matches what Anthropic reported. In its January 26, 2026 article on how its marketers work with Claude, the company said its Influencer Marketing team used Claude to write scripts for influencers and podcasts, which freed up 100+ hours per month to focus on higher-value work. The figure is Anthropic's own, given as one of five examples from across its marketing organization. The other four came from Customer Marketing, Digital Marketing, Product Marketing and Partner Marketing, and they appeared alongside the story of growth marketer Austin Lau and his Claude Code workflows.